An analyst at a retail chain asks an agent a question about one column of a very large sales table. The answer arrives slowly and costs more than she expected, because the entire table was fed to the model first.

Anthropic's April 2026 article on agent harness design uses this case. A common assumption is that every tool result should flow back through Claude's context window. Processing results as tokens can be slow, costly and unnecessary when a result only needs passing to the next tool, or when only a small slice matters. With the table, Claude pays the token cost for every row it doesn't need.

Her developers could add hard-coded filters to the tool, and the article says that can tackle the problem. However, the harness, the software around the model, is then still making an orchestration decision that Anthropic says Claude is better positioned to make.